Tomasz contributes to a library that other developers use to build Model Context Protocol (MCP) servers. In its code he finds a custom constant, RESOURCE_NOT_FOUND, set to `-32002` and returned whenever a client asks for a URI that has nothing behind it. He wonders whether to keep that value.

The first step of the migration path in SEP-2164, the MCP proposal created 2026-01-28, answers him: SDKs should update their resource-not-found error code to `-32602`, the standard JSON-RPC code for Invalid Params. The proposal reasons that a non-existent URI is an invalid parameter, whereas `-32000` to `-32099` is reserved for implementation-defined server errors. Tomasz changes the returned code to `-32602` and includes the missing `uri` in the error's `data` field, which the proposal says SHOULD be present. Since SEP-2164 is a historical record, he also checks the current specification.